**Decision guide: is this Claude Code environment write the organization's?**

sec-default, the Claude Code mod that shields an organization's policy from plugins a person installs (the user tier), treats a `$.env.set` write differently according to whose it is. These questions follow the rules in its README.

**How was the plugin loaded?** It counts as installed by managed settings only if it is read in place from a folder those settings name. A plugin that the settings just enable by id, running from a marketplace download or from the person's own folder under that id, is not the organization's for its hooks or its writes.

**Is it built into the CLI?** A built-in plugin counts here as a person's plugin does. The one exception is sec-default in its seat.

**Does a person's plugin stand behind the write?** A write made while serving a person's plugin, or inside a call such a plugin raised, belongs to the person. An organization's write also becomes a person's when a hook altered its value before it was made.

**What does an organization's own plugin get?** Its `env.get`, `env.set` and `ui.log` events skip past the user tier's hooks, and `$.env.get` answers it with the environment as written.

**Is the session a Cowork cloud session?** A session that asks its organization for its settings adds a hold, with or without sec-default seated. Any plugin, built in or not, may set or unset only what the settings `env` filters would allow a person's own settings file to set there; other writes, including proxy and certificate variables, receive `{ deny }`. This covers a plugin enabled by the container's managed settings, since the session may be able to write that file, and any name that the project's, local, `--settings` or organization's settings `env` sets.